**What credentials and role does my own Managed Agents worker need on Claude Models on Google Cloud (Anthropic managed)?**

Use Google Cloud credentials, and grant the worker `roles/claude.user` on the project. The worker is the process that picks up work for a self-hosted environment and executes tools on your infrastructure; on this platform you write it yourself against the Environments Work endpoints. Granting `roles/claude.admin` would also work, but it brings organization-level access along with it, while `roles/claude.user` is sufficient. Skip the Console's "Generate environment key" step, because Console-generated environment keys don't work on this platform.